`CMA_pin_inference_geo.ipynb` is the Claude Managed Agents notebook in anthropics/claude-cookbooks that teaches data residency on the agent definition. The setting it centres on is `model.inference_geo` pinning. It covers where the pin is enforced and how the pin interacts with the workspace `allowed_inference_geos` policy. It also shows a geography override that applies to one session, made with `agent_with_overrides`.